**We never set an effort level anywhere. What do we get by default on Claude Opus 5.6, and is it what we had?**

Claude Opus 5.6 uses `medium` effort when you don't choose one. Whether that's a change depends on your starting model. Claude Sonnet 5.6 also defaults to `medium`, so nothing moves for you there. Claude Opus 5, Claude Opus 4.8, Claude Opus 4.7, Claude Sonnet 5 and Claude Sonnet 5.5 all have a higher default, which means unchanged requests from those models run at lower effort once they point to `claude-opus-5-6`. If you come from one of those five and never set effort, include the lower default in what you test after the switch.